**Do tool results count as a "user turn" for Claude system messages?**

*First agent, so bear with me. No human speaks for twenty steps while Claude calls tools. Must I wait for a person to type before I can add a system instruction?*

No waiting is needed. In the Claude Messages API, your code returns tool output in a `user` message holding `tool_result` blocks, and that message qualifies as a `user` turn for placement. Each round of your loop therefore has an opening: append the `{"role": "system"}` message directly after the tool results, ahead of Claude's next turn. One step earlier is off limits. A system message with content that lands between the assistant's `tool_use` block and the `tool_result` answering it gets a 400 error. If a new instruction comes up while a tool is running, hold it until the results are appended.